The `anthropic_beta_bedrock_` prefix marks the Terraform resource types for Claude Managed Agents on Amazon Bedrock. In Anthropic's provider, which is in beta, they include `anthropic_beta_bedrock_agent` for an agent, `anthropic_beta_bedrock_memory_store` for a memory store and `anthropic_beta_bedrock_memory` for a memory. They are separate from general types such as `anthropic_beta_agent`. A provider block set to `platform = "bedrock"` should manage only the Amazon Bedrock types.